To keep the files of a Claude Code plugin clear, an author should spell words out rather than abbreviate them, pick names that say what each component does, and keep file names consistently matched to the purpose of the component they hold. A component is a plugin part such as a command, agent, skill or hook. This three-part guidance is the Naming entry among the best practices in `component-patterns.md`, a reference in the plugin-structure skill of Anthropic's plugin-dev plugin (GitHub repository anthropics/claude-plugins-official).